"How much should I enlarge a crop before sending it back to Claude?" asks a hobbyist who feeds Claude pieces of circuit schematics. She has been multiplying every crop by three, which leaves tiny crops small and makes big ones overshoot.

The Claude Cookbook's Python zoom tool replaces the fixed multiplier with `zoom_size()`. It reuses `resized_size()`, the helper that finds the largest aspect-preserving size within the model's image limits whenever its input exceeds them. Pushing the crop's dimensions far past the limits makes that search come back down to the largest size that fits:

```python
def zoom_size(width: int, height: int) -> tuple[int, int]:
    return resized_size(width * 10_000, height * 10_000)
```

With the high-resolution limits of models such as claude-fable-5 and claude-sonnet-5 (2576 pixels, 4784 visual tokens), a 1325x233 crop is magnified to 2576x453. Standard-tier models need both limits set to 1568.